A developer adding long-term notes to a game-design assistant stores them in a folder on the same server as the application's configuration files, and assumes that the API will block any unsafe file request.

That assumption is wrong for the memory tool on the Claude API. The tool is client-side: Claude only requests operations, and the developer's application runs every one of them against storage that it controls. Security safeguards are therefore the developer's responsibility.

The handler must validate every path in every command, because a malicious path such as `/memories/../../secrets.env` can reach files outside the `/memories` directory. In Python, `pathlib.Path.resolve()` and `relative_to()` help confirm that a path stays inside it. Other safeguards also fall to the application, including capping how large a file can grow and periodically deleting files that haven't been accessed in a long time.